Something looks like a copy-paste error in the model comparison for a film trivia app: five Claude models with three different input prices all show $0.20 per million tokens (MTok) for rereading the app's stored movie database.

The figures are correct. With prompt caching on the Claude API, a cache hit (reuse of an already cached prefix) is priced as a multiple of base input, and the multiplier differs by model.

| Models | Base input | Multiplier | Cache hit |
| --- | --- | --- | --- |
| Claude Fable 5.2, Claude Mythos 5.2 | $8 / MTok | 0.025x | $0.20 / MTok |
| Claude Opus 5.6, Claude Opus 5.5 | $4 / MTok | 0.05x | $0.20 / MTok |
| Claude Sonnet 5 | $2 / MTok | 0.1x | $0.20 / MTok |

Mythos 5.2 has limited availability. Only the hit price matches across the three rows; cache writes and output tokens still differ, so the developer compares those columns separately.